**Q: Hand-editing is faster, so I just correct bad rows in our auto-generated test set whenever I notice them. That keeps the eval for our Claude API app clean, right?**

It cleans only the rows you happened to see. When cases come out of a pipeline, a flawed item is a symptom of a problem upstream, and the same problem has likely produced sibling cases that you haven't read. Suppose you find a question whose expected answer is cut off halfway. Repairing that row leaves the cause in place, along with the other rows it damaged. Filtering the output has the same weakness. Work out what in the generator produced the flaw, adjust the generator, and regenerate the cases.